**Can Claude in Excel make charts? I need a waterfall for deferred revenue and my data isn't laid out for one.**

Yes. Tell Claude in Excel what visualization you need and it builds the chart, creating helper tables when they are necessary. For a rollforward, which traces a balance from its opening figure to its closing figure, you could write:

```
Create a waterfall chart showing the Q3 deferred revenue rollforward—beginning balance, bookings, revenue recognized, adjustments, and ending balance.
```

That prompt specifies the chart type, the period and the five components to show. The first version may not be what you wanted, and in that case Claude will rebuild the chart.